# Postmortem: a narrow database column that broke second turns after a Claude web search

**Setting.** A travel assistant used the Claude Messages API with `claude-opus-5-6` and the `web_search_20250305` tool. It saved each response in a table, one row per content block, and rebuilt the history from those rows.

**What users saw.** First questions were answered normally. Follow-up questions failed with a 400 validation error whenever the earlier answer had involved a search.

**Investigation.** The team first looked for a search failure, but those arrive differently: when the tool itself hits a problem such as a rate limit, the HTTP status is still 200, and the `web_search_tool_result` block holds one `web_search_tool_result_error` object where the list of results would be. The 400 validation error pointed at the request.

The stored rows had the order expected of a direct search:

1. a `text` block in which Claude announced the search (this block is optional),
2. a `server_tool_use` block with an `srvtoolu_...` id, `"name": "web_search"` and the `query` inside `input`,
3. a `web_search_tool_result` block pointing back through `tool_use_id` and listing `web_search_result` items,
4. `text` blocks with a `citations` array.

**Cause.** The column cut long values short, so `encrypted_content` in the third block was altered. The API decrypts that field to put the search results back into Claude's context, and it rejects a request in which the field is modified or missing.

**Fix.** The service now stores the assistant's content blocks whole and replays them exactly as received. The same storage path serves long-running search turns that the API pauses with `stop_reason: "pause_turn"`, since continuing one means sending the paused assistant message back unchanged in a new request.